Support tickets and customer issues come from ticketing; accounts, contacts and opportunities from a CRM; tasks, issues, epics and milestones from project management; internal documentation and runbooks from a wiki or knowledge base. Docs, sheets, slides and PDFs sit in cloud storage, while email holds emails, attachments and conversations, and chat holds messages, threads, channels and DMs. These seven categories, which a user can mix in any combination, are what the Enterprise Search plugin in Anthropic's knowledge-work-plugins repository is able to search.